`hookSpecificOutput.additionalContext` is a value that Stop and SubagentStop hooks in Claude Code have been able to return since version 2.1.163. It is the `additionalContext` field inside the hook's `hookSpecificOutput`. When one of these two hook types returns it, Claude receives the content as feedback and the turn keeps going. The result is not labeled a hook error.